A junior systems administrator has just joined a retail chain's IT team. He faces recurring jobs, such as looking into a misbehaving machine or sorting out why something failed, and he would like ready-made starting points for them.

The official Automox MCP server, which links Claude to an Automox environment, comes with 6 workflow prompts. Its Claude marketplace listing names all of them:

```
audit_policy
investigate_device
onboard_group
patch_tuesday
security_posture
triage_failure
```

Going by the names, investigate_device fits his misbehaving machine and triage_failure fits the failure he has to sort out. The other four concern auditing a policy, onboarding a group, Patch Tuesday and security posture. These six prompts are provided in addition to the server's 133 MCP tools and 14 MCP resources.